**Q: I'm new to this. To publish a plugin for our organization through the Claude platform API, I assume I first register an empty plugin and then upload the files in a second call?**

That second call isn't needed for the first release. In the Claude platform's beta organization Plugins API, the Create Plugin endpoint does both jobs in one request: you upload the files of the first version, and the call creates the Plugin together with that version.

```
POST /v1/organizations/plugins
```

The Plugin that results is organization-owned. A separate endpoint, `POST /v1/organizations/plugins/{plugin_id}/versions`, exists for adding further versions to a Plugin that has already been created.